A pitfall awaits C# developers who work with both beta and non-beta Claude API calls: Anthropic's official C# SDK reuses some type names across two namespaces.

```csharp
using Anthropic.Models.Messages;      // for client.Messages.*
using Anthropic.Models.Beta.Messages; // for client.Beta.Messages.*
```

Each of these namespaces has its own request parameters type under an identical name, and the client path being called decides which to pick. That shared name is `MessageCreateParams`. A second name defined on both sides is `Speed`.